**Q: Some of our companies are years from a sale and one goes to market next year. Does Anthropic's ai-readiness skill treat them differently when it recommends AI projects?**

It does. The ai-readiness skill, in the private-equity plugin of Anthropic's financial-services GitHub repository, says that hold period, the time left before the firm exits an investment, drives urgency. A portfolio company 3 years from exit can afford a foundational data project. A company 12 months from exit needs something that shows up in the LTM EBITDA (last-twelve-months earnings before interest, taxes, depreciation and amortization) for the CIM, the confidential information memorandum, or the project should be skipped. The skill has Claude ask up front for the hold period remaining per company if the materials don't make it obvious.